**One request out of the batch failed: what goes in the log?**

Suppose "request-2" fails inside a batch sent to Claude's Message Batches API. A helpful log entry shows which request failed and the kind of error. In Rust, the first part is the result line's `custom_id`, bound to `id`, and the second part comes from converting the error to an `anthropic::ErrorEvent`:

```rust
eprintln!("[{id}] {:?}", anthropic::ErrorEvent::from(&result.error).kind());
```

The `result` used here is bound by the Anthropic Rust SDK's variant for failed requests, `MessageBatchResult::Errored(result)`.